**Q: Terms, bucket, workspaces for EFS. How many times do we go through that?**

Once. When your company serves Claude to its customers, the organization setup for Enterprise Frontier Safeguards (EFS, in beta) is a single pass covering those three items, and "Set up your organization" is the guide that walks through it.

Getting EFS for your own staff is separate work. Their use of Claude belongs in an internal organization, distinct from the one carrying customer traffic, and it can get EFS under the same EFS terms. For that you create or link the internal organization (the link can't be undone), wait for any copy of Legacy zero data retention to finish, and set up EFS in a new workspace there.